To work out which kinds of refusal an application might see from the Claude model it calls, a developer needs a mapping between models and the values that classify declined requests. Claude Platform documents the mapping value by value: every refusal category value comes with the models that return it. Someone switching an application to a different Claude model can check that mapping again in Anthropic's reference named "Refusal categories."